**We went live with just our own CA and now want to issue the server certificate too. What's the move for an existing MCP tunnel install on Claude Enterprise?**

Plan on a second install that replaces the first. That is how a running install changes its certificate option, and going from "your own CA" to "your own server certificate" is such a change. The same applies to moves involving the third option, the setup token. Know what shifts once the new install takes over: the certificate authority (CA) key is held in your own certificate system instead of the deployment, and you take on issuing, checking and renewing the server certificate that the tunnel stack's setup component used to handle.